**Our Claude Code allowlist includes only an older Opus. I remember `/model opus` being rejected in that setup. Still true?**

That was the behavior before v2.1.205. Now, on the Anthropic API and Claude Platform on AWS, a family alias (`opus`, `sonnet`, `haiku`, or `fable`) whose usual model is blocked by `availableModels` resolves to the newest version of that family the list permits. Claude Code shows a notice that names the requested and substituted models. Take this list:

```json
{
  "availableModels": ["sonnet", "claude-opus-4-6"]
}
```

Both `/model opus` and `--model opus` select Claude Opus 4.6 here. When the list permits no version of the family at all, there is nothing to substitute, so the alias is rejected or replaced like any other blocked value.